**I already understand that the Fourthwall plugin for Claude makes products. What does it offer someone who wants to sell them instead of just ordering for themselves?**

Selling is the second use that Fourthwall's Claude marketplace listing describes. You can sell your products online or run a campaign with Fourthwall. The listing names three selling tasks that you can do without leaving the chat: managing promotions, tracking orders and seeing what is selling. A seller with a line of hoodies and mugs, for example, could manage a promotion and then check which items are selling, all within the Claude conversation where the Fourthwall plugin is in use.